**Is there a separate URL for tool calling on the Claude API? Our backend is in a language with no official SDK, so I'm building the HTTP request by hand.**

Tool use goes through the ordinary Messages endpoint. POST to `https://api.anthropic.com/v1/messages` with the same three headers a basic message request uses: `Content-Type: application/json`, `x-api-key` with your key, and `anthropic-version: 2026-10-21`. The change is in the JSON body, where a `tools` array sits at the top level beside `model`, `max_tokens` and `messages`. Each entry in that array describes one function Claude may call. This request offers `claude-opus-5-6` a weather tool:

```bash
curl https://api.anthropic.com/v1/messages \
  -H "Content-Type: application/json" \
  -H "x-api-key: $ANTHROPIC_API_KEY" \
  -H "anthropic-version: 2026-10-21" \
  -d '{
    "model": "claude-opus-5-6",
    "max_tokens": 16000,
    "tools": [{
      "name": "get_weather",
      "description": "Get current weather for a location",
      "input_schema": {
        "type": "object",
        "properties": {
          "location": {"type": "string", "description": "City name"}
        },
        "required": ["location"]
      }
    }],
    "messages": [{"role": "user", "content": "What is the weather in Paris?"}]
  }'
```